Home inspectors dictate findings room by room, and a report app written in Python should turn them into a buyer-friendly summary in which each statement traces back to a room's entry.

One Messages API call does it, using Claude API citations with a custom content document, where each text block is one citable chunk. The user message's `content` lists the document first, with citations enabled, and the instruction second:

```python
client = anthropic.Anthropic()

response = client.messages.create(
    model="claude-opus-5-6",
    max_tokens=1024,
    messages=[
        {
            "role": "user",
            "content": [
                {
                    "type": "document",
                    "source": {
                        "type": "content",
                        "content": [
                            {"type": "text", "text": "Kitchen: faucet drips."},
                            {"type": "text", "text": "Attic: insulation is thin."},
                        ],
                    },
                    "title": "Inspection findings",
                    "citations": {"enabled": True},
                },
                {"type": "text", "text": "Summarize this document."},
            ],
        }
    ],
)
print(response)
```

The example uses `claude-opus-5-6`, and all active models support citations. The feature is not available in Managed Agents.